**Example YAML for forwarding developer identity from the Claude apps gateway**

*Need a sample config. Claude apps gateway → our proxy, with user identity attached. What goes where?*

Put it in the `upstreams:` list of `gateway.yaml`, the list that tells the gateway where to send inference. For a proxy at `upstream-gateway.internal.example.com`:

```yaml
upstreams:
  - provider: anthropic
    base_url: https://upstream-gateway.internal.example.com
    auth:
      api_key: ${PROXY_KEY}
    forward_user_identity: true        # default false
```

The provider stays `anthropic` even though `base_url` names your proxy. `${PROXY_KEY}` is read from an environment variable at boot, and boot fails if it is undefined. `forward_user_identity: true` makes the gateway tell the proxy which developer sent each request. It needs a gateway running Claude Code v2.1.233 or later, and `base_url` must be a proxy you operate.